A team bringing instructions and harnesses built for earlier models to Claude Mythos 5.2 or Claude Fable 5.2 can find advice, prompt text and an order for applying it in one Claude Platform docs page. The same page handles reports and refusals, built-up caution, subagents, progress updates, code ownership, approvals, early stopping and effort for those two models. Fetch `https://platform.claude.com/docs/en/build-with-claude/prompt-engineering/prompting-claude-fable-5-2.md`, the guide named Prompting Claude Fable 5.2.